**Bug hunt: four departures from Anthropic's Claude moderation pattern (Python SDK)**

This draft was adapted from Anthropic's `moderate_message` example. Find four places where it strays.

```python
assessment_prompt = f"""Determine whether the following message warrants moderation.
<message>{message}</message>
<categories>
{unsafe_categories}
</categories>
Use this format:
{
"violation": <Boolean>,
"categories": [Comma-separated list of violated categories]
}"""
# request and parsing omitted
violated_categories = assessment["categories"]
```

**1. Raw list.** The example first builds `unsafe_category_str = "\n".join(unsafe_categories)` and places that string between the `<categories>` tags, one category per line. The `<message>{message}</message>` line is already right.

**2. Single braces.** An f-string reads `{` as the start of an expression. The JSON template belongs between `{{` and `}}`.

**3. Weak format instruction.** The example prompts demand ONLY a JSON object in the given format and close with "Do not include markdown formatting or code fences in your response." The request and parsing steps show why:

```python
response = client.messages.create(
    model="claude-haiku-4-5-20251001",
    max_tokens=200,
    messages=[{"role": "user", "content": assessment_prompt}],
)
text_block = next(block for block in response.content if block.type == "text")
assessment = json.loads(text_block.text)
```

The first text block goes to `json.loads` untouched, so fences or extra prose would break the parse. The Haiku model is there for lower costs, and `client` is `anthropic.Anthropic()`.

**4. Borrowed accessor.** Direct indexing with `assessment["categories"]` is what the risk-scoring example, `assess_risk_level`, does. The binary example reads the field conditionally:

```python
contains_violation = assessment["violation"]
violated_categories = assessment.get("categories", []) if contains_violation else []
```